During live Claude workshops, a corporate trainer wants a projected counter that rises as attendees start their first chats. The developer building it must decide what to promise: instant numbers, or numbers that trail the room a little.

The counter reads the Compliance API Activity Feed (`GET https://api.anthropic.com/v1/compliance/activities`), where activities are queryable within 1 minute of occurring. A `claude_chat_created` entry may therefore appear up to a minute after the attendee acts, and a caption such as "may lag by a minute" describes the display honestly.

Two exceptions would matter if the same screen later showed other event types. Some `ccr_session_deleted` activities take longer than a minute to become queryable, and Security posture activities can also take longer. The one-minute caption should not be applied to either of those.